Customer feedback reaches a furniture restorer from everywhere: public ratings, payment disputes, support tickets and irritated emails. He wants to know what it all adds up to.

Step 2 of the marketing-monday skill, part of Anthropic's Small Business plugin, runs the `review-reputation` skill to sort it. The inputs are public reviews, PayPal disputes, HubSpot tickets, and email threads containing complaint language, plus pasted or exported reviews when nothing reads them directly. Three outputs come back: three to five themes with verbatim quotes, the reviews that need a reply, and the customers who have gone quiet. The themes and the direction of his rating move into the weekly growth brief. Drafted replies are handled differently. They are carried as a separate approval queue and do not count as brief content.